**Need an allowlist of models for our Resumable Messages toggle**

*Our router picks among Haiku, Sonnet and others per request. I want to enable the feature only where it's supported. What goes on the list?*

Fourteen models support the Resumable Messages beta. Grouped by family:

* **Haiku:** `claude-haiku-5-5`
* **Sonnet:** `claude-sonnet-5`, `claude-sonnet-5-5`, `claude-sonnet-5-6`
* **Opus:** `claude-opus-4-8`, `claude-opus-5`, `claude-opus-5-5`, `claude-opus-5-6`
* **Fable:** `claude-fable-5`, `claude-fable-5-1`, `claude-fable-5-2`
* **Mythos:** `claude-mythos-5`, `claude-mythos-5-1`, `claude-mythos-5-2`

Match on these exact names and not on the family. Haiku has a single entry, `claude-haiku-5-5`, and `claude-opus-4-8` is the only version 4 model among them. The beta header is `resumption-2026-10-08`.